**Questions and answers for a team adopting pr-review-toolkit**

*What is it?* The PR Review Toolkit is a plugin kept in claude-plugins-official, Anthropic's GitHub repository. It bundles 6 specialized agents for reviewing pull requests, with coverage of code comments, test coverage, error handling, type design, code quality and code simplification. The agents work individually when a review has one target, or together when a pull request needs comprehensive analysis.

*How does someone install it?* By the README's instructions, a user runs `/plugins`, finds "pr-review-toolkit" in their personal marketplace and installs it. Adding it manually to settings is the alternative if needed.

*Which agent handles an everyday review?* That job goes to code-reviewer, the general reviewer for project guidelines. It checks CLAUDE.md compliance, style violations, bugs and code quality issues. It fits three moments: after code is written or modified, before changes are committed, and before a pull request is created.

*How should its scores be read?* Each issue from code-reviewer is scored between 0 and 100. Anything from 91 to 100 counts as critical.

*Will the agents run without being asked?* They may. The README says Claude may proactively use them based on context. Writing code may bring in code-reviewer, adding docs may bring in comment-analyzer, and adding types may bring in type-design-analyzer. Before a pull request is created, Claude may use multiple agents as appropriate.